To get a recipe website's code in front of an agent, a freelancer has been pasting source files into the first message and copying edits back afterward. A `github_repository` resource in Managed Agents replaces that routine. It clones the repository into the session container during initialization, before the agent begins, and the agent can read, edit, commit and push with `git` through `bash`.

In Python, the resource goes in the `resources` list of `client.beta.sessions.create`:

```python
import os

session = client.beta.sessions.create(
    agent=agent.id,
    environment_id=env_id,
    resources=[{
        "type": "github_repository",
        "url": "https://github.com/owner/repo",
        "authorization_token": os.environ["GITHUB_TOKEN"],
        "checkout": {"type": "branch", "name": "main"},
    }],
)
```

`agent` is a previously created agent and `env_id` names the container's environment. The `type`, `url` and `authorization_token` fields are required, and the token is a GitHub Personal Access Token with repository access. The optional `checkout` selects `main` here, and without it the default branch is used.